**Claude Code needs `git` on the Windows `PATH` to add a marketplace**

A `git` executable found only in the current directory is one that Claude Code refuses to run; it needs `git` on `PATH` to clone a plugin marketplace, the catalog that plugins come from. Windows users can meet that requirement by installing Git for Windows, starting a fresh terminal, confirming that `git --version` shows a version, and running `marketplace add` once more. Without it, the add reports `Failed to clone marketplace repository: Command 'git' not found or is in an unsafe location (current directory)`.